A Slack channel with its own @Claude overlay, called a channel agent scope, ends up with everything it adds plus everything provided by the workspace agent scope and the org-level agent above it. It can extend that set, and it has no means of dropping a parent's entry. This rule is union inheritance, which the `config-guide` skill in Anthropic's claude-tag-troubleshoot plugin assigns to two fields: skills and plugins.